**If a customer hits refresh in the middle of a Zoom Cobrowse session, do they have to start over?**

Not if they reconnect in time. The Zoom Cobrowse SDK supports auto-reconnect with a recovery window of 2 minutes, after which the session ends. The zoom-cobrowse-sdk skill in the partner-built Zoom plugin checks the status inside the `init` callback:

```javascript
ZoomCobrowseSDK.init(settings, function({ success, session, error }) {
  if (success) {
    const sessionInfo = session.getSessionInfo();
    if (sessionInfo.sessionStatus === 'session_recoverable') {
      session.join();  // Auto-rejoin previous session
    } else {
      session.start({ sdkToken });
    }
  }
});
```

A status of `'session_recoverable'` leads to `session.join()`, which rejoins the previous session, and any other status starts a new one. Refresh reconnection also requires third-party cookies to be enabled in the browser.